**Q: Getting a 400 from Claude Sonnet 5.6 with `ThinkingConfigDisabled`. I dropped effort to `LOW` and it still fails. Would a small token budget work instead? Java SDK.**

Neither change will work. Thinking, the reasoning Claude does before answering, is always on for Claude Sonnet 5.6, and the same holds for Claude Opus 5.6 and Claude Opus 5.5. A request carrying `ThinkingConfigDisabled` gets a 400 on these three models at every effort level, from `LOW` to `MAX`. A thinking budget, written as `ThinkingConfigEnabled.builder().budgetTokens(N)`, is also answered with a 400.

Remove the disabled config, and either omit `.thinking(...)` or send `ThinkingConfigAdaptive`. To control thinking depth on these models, set effort instead:

```java
.outputConfig(OutputConfig.builder()
    .effort(OutputConfig.Effort.LOW)
    .build())
```